**Decision guide: which kind of file is this export?**

In Claude for Manufacturing, the `quote-build` skill derives machine hours from two inputs, routings and operation actuals, which the data-consolidate skill loads. Neither input adds a seventh identifier to the skill's six join keys. Routings join on part; actuals rows join on production work order and part. Work center travels as a pair, as a key would, but is mapped instead of joined.

Column names differ between ERP systems while their meaning stays the same, so data-consolidate identifies these files by header signature. It ignores case and folds punctuation as rung 3 of its normalization ladder does for keys, the rung at which `PN-4471-B`, `PN_4471_B` and `PN4471B` collapse to one form.

1. **Part number, operation sequence (`op_seq`, `operation`, `oper no`), work center or resource, setup time and run time per unit all present?** It is a routing. Revision, operation description, a time unit column, an as-of or effective date and an outside-processing flag are usual extras.
2. **Production work order, operation sequence, work center, hours booked and quantity completed all present?** It is operation actuals. Hours may be split into setup and run or given as one lumped figure. Part number, closed date and unit of measure usually come along.
3. **Work order and hours, but no operation sequence?** It is a work order cost file. Name it so and keep it out of `operation_actuals`.
4. **Is a time unit declared?** Take it from a header such as `setup_hours` or `run_min_per_unit`, or from a unit column. Magnitude proves nothing, since 0.12 is believable in hours and in minutes. With no declaration, the unit is `undeclared` and the row is flagged.